Every morning, a neighbourhood bakery's Go script is meant to ask Claude for one line of chalkboard copy. The owner's nephew has a client created and now needs the code that sends a single question.

In the Claude API Go SDK, that is `client.Messages.New`. It takes a context and an `anthropic.MessageNewParams` value holding the model id, `MaxTokens` and the list of messages. This example uses Claude Opus 5.6:

```go
response, err := client.Messages.New(context.Background(), anthropic.MessageNewParams{
    Model:     "claude-opus-5-6",
    MaxTokens: 16000,
    Messages: []anthropic.MessageParam{
        anthropic.NewUserMessage(anthropic.NewTextBlock("Write one chalkboard line about rye bread.")),
    },
})
if err != nil {
    log.Fatal(err)
}
```

`anthropic.NewTextBlock` wraps the text, and `anthropic.NewUserMessage` turns it into a user message. The call returns two values, and the script checks `err` before it reads anything from `response`.